**I thought autocomplete in MCP was only for resource URI templates. Can prompt arguments get suggestions too?**

It isn't limited to resources. Model Context Protocol prompts, the reusable templates that users invoke, support parameter completion much as resources do. The method is the same one, `completion/complete`. For prompts its purpose is to suggest argument values, and it returns an array of suggested values.

The benefit is discovery: a person filling in a prompt's arguments can find valid values instead of guessing. So `completion/complete` belongs among the prompt operations, next to `prompts/list` (which discovers prompts) and `prompts/get` (which retrieves one), as well as among the resource operations.